An IT trainer has watched the agent in Anthropic's computer-use-best-practices demo browse the web without touching her screen. Now she wants to see it open a real Mac application and type into it.

That requires the demo's desktop tool, which can be tried once the macOS Screen Recording and Accessibility permissions are granted. The example command is:

```bash
python -m computer_use "open TextEdit and type hello world"
```

This run moves the user's real mouse and keyboard. The `first-run` skill in the claude-quickstarts repository, which instructs Claude on guiding a first run, tells Claude to warn the user of that again when offering this step. The demo's README adds that the agent has no safeguards against deleting or overwriting important data or operating any application, and it says to run the agent inside a disposable macOS VM.